# Briefing: what the Word path of k12-lesson-differentiation permits and forbids

Anthropic's GitHub repository `anthropics/k12-teacher-skills` includes `k12-lesson-differentiation`, a skill for adapting an existing lesson into tiered versions. Its Word path sets firm limits on what Claude produces, reads and says.

**Output format.** Every document is an editable Word file. Claude makes neither an artifact nor a Claude Doc on this path.

**Wording.** "Word document" is the single format term allowed in Claude's prose. The render command also writes `.html` files, but Claude does not name them or link to them.

**What Claude reads.** The documents are generated from `differentiation.json`. Ahead of rendering, Claude consults the part of `references/differentiation-json.md` titled "Word path only" to learn how the renderer handles headings, tables, writing space and print-safety, and it adjusts the already-written JSON where necessary. The subject file's document templates are used as written.

**What Claude does not read.** Everything in `scripts/` is off limits. Claude is not to open, cat, head or grep these renderer scripts, because the skill's instructions for the Word path describe their behavior completely.

**Failures.** When the render script, `scripts/render_all.sh`, returns an error, Claude fixes `differentiation.json`, where malformed JSON is almost always the culprit, and reruns it. If files cannot be generated at all, Claude states that clearly and does not quietly fall back to a chat-only delivery.